Custom workspace limits come in two kinds on Claude Platform: spend limits and rate limits. Each workspace can have its own, and their purpose is to protect against overuse and to ensure that resources are distributed fairly. They work in one direction only. A workspace limit can hold a workspace below the organization's limits, but it cannot raise those limits.